A seat on the Claude Team plan is for one named individual. The usage limits that come with it can't be transferred to another team member or shared among several members. For example, someone who used little of their allowance in a given week cannot hand the remainder to a teammate who has already reached their own limit.